Adapting a pretrained language model to a particular writing style, task, or domain can be done by continuing its training on a new dataset, whose traits and patterns the model starts to imitate. This technique is called fine-tuning. Anyone applying it needs to weigh the choice of data carefully, along with how the model's biases and performance might change. It is a general technique, and one currently unavailable in the Claude API.